A screenplay-coverage tool pins its quick loglines to `claude-haiku-4-5-20251001` and its long notes to `claude-opus-4-6`. The developer wants film studios to pay for this usage through their own Claude organizations and fears a forced model migration first.

Neither pin has to change. Linked billing, in beta on the Claude API, supports both IDs. The supported models are:

- **Opus:** `claude-opus-4-5-20251101`, `claude-opus-4-6`, `claude-opus-4-7`, `claude-opus-4-8`, `claude-opus-5`, `claude-opus-5-5`, `claude-opus-5-6`
- **Sonnet:** `claude-sonnet-4-6`, `claude-sonnet-5`, `claude-sonnet-5-5`, `claude-sonnet-5-6`
- **Haiku:** `claude-haiku-4-5-20251001`, `claude-haiku-5-5`
- **Fable:** `claude-fable-5`, `claude-fable-5-1`, `claude-fable-5-2`
- **Mythos:** `claude-mythos-preview`, `claude-mythos-5`, `claude-mythos-5-1`, `claude-mythos-5-2`

If the tool later moves its long notes to a 5-numbered model such as `claude-opus-5-6`, studios can still be billed. Requests that send `billing_policy`, the body field that picks the payer, need the beta header value `user-profiles-billing-2026-10-01`.